A prompt on a Model Context Protocol (MCP) server may need input, such as which document to work on. With FastMCP in Python, that input is declared in the signature of the prompt function: the argument gets a name, a type annotation, and a short explanation of what it holds. The explanation is attached through `Field` and its `description` argument, as in this declaration for a document id:

```python
doc_id: str = Field(description="Id of the document to format")
```